A company running several Claude models, say Claude Haiku 4.5 for one feature and Claude Sonnet 5.6 for another, may want to check in one place where each model stands in its lifecycle and what Anthropic has committed to about its retirement. Both kinds of information are published together for every Claude model. The page that holds them is Model deprecations, part of the Claude Platform documentation, at https://platform.claude.com/docs/en/about-claude/model-deprecations.